**The `claudeai-` marketplace prefix**

In Claude Code, a marketplace is a catalog that plugins are installed from, and a marketplace name beginning with `claudeai-` identifies one that is hosted on claude.ai. You add this kind by its name, from your shell, using the `--claudeai` option:

```shell
claude plugin marketplace add --claudeai <name>
```

This is the fix when `/plugin install` reports `Marketplace "<name>" not found` and the name has that prefix.